Claude sometimes finishes a web task in a different browser from the one a user expected, and sometimes it stops to ask first. The difference is how the browser was chosen. A user who named the browser in the request gets asked before any switch. Otherwise Claude moves between Claude in Chrome and the built-in browser on its own when the user's **Preferred browser** isn't available.